# Decision guide: Claude Code when you are away from the keyboard

Several features of Claude Code, Anthropic's agentic coding tool, let work continue while you are not at your desk. They solve different problems, so pick by asking what should keep the work moving.

**You have a local session and want to keep working in it from another device.** Choose Remote Control. It is the best option for continuing a local session from a phone or another device, including any browser.

**You want to start a task locally and carry on from mobile.** Run this command, then pick up the task in the Claude mobile app:

```bash
claude --cloud
```

**Outside events need to reach a session.** Use Channels. This feature pushes events into a Claude Code session from Telegram, Discord, iMessage, or webhooks of your own.

**The clock should start the work.** For a recurring schedule, such as morning PR reviews or a weekly dependency audit, use one of two kinds of scheduled task:

| Option | Where it runs | What that gives you |
| - | - | - |
| Cloud scheduled tasks (formerly routines) | In the cloud | They keep running when your computer is off and can also trigger on API calls or GitHub events |
| Desktop scheduled tasks | On your machine | They have direct access to your local files and tools |

Cloud scheduled tasks can be created from the web, from the Desktop app, or by running `/schedule` in the CLI.